**Do I have to memorize command names to use Claude's Small Business plugin? There seem to be a lot of them.**

Memorizing isn't necessary. The Small Business plugin offers two ways to run a skill, which is a set of instructions for one specific task. You can type `/` in the chat bar and pick the skill from the list that appears. Or you can describe the job in plain English, for instance "help me figure out what to reorder," and Claude picks the skill that fits. Whichever route you take, Claude follows that skill's instructions for the task. The slash list suits you when you know which skill you want, and plain English works when you only know the job.